**Q: Help, I've got hours of work in a Claude Code conversation that now only answers with `tool_use.name: String should have at most 200 characters`. I tried `/compact` and `--resume` and both give the same error. Do I have to throw it away?**

No, the conversation is recoverable. Before v2.1.281, a tool call whose name ran over 200 characters stayed in the history. The Claude API then rejected every request that re-sent the conversation, and `/compact` and `--resume` both do that, so they hit the same error.

Update Claude Code first:

```bash
claude update
```

Then resume the conversation. The updated version repairs the overlong name when it loads the transcript, cutting it to 200 characters, so the stuck conversation works again.